**Every time I run a shell command with `!` in Claude Code, Claude comments on the output. I usually want to run three or four and then ask one question. Can it hold off?**

Yes. The `respondToBashCommands` setting chooses whether Claude replies after you run a shell command with the `!` prefix in the input box. It's a Boolean that defaults to `true`, meaning Claude Code adds the command's output to the conversation and Claude responds to it. Put this in any settings file to change that:

```json
{
  "respondToBashCommands": false
}
```

With `false`, the output is still added to context, but no reply follows. You can run several commands in a row and then ask Claude about them together.